No reasoning at the start of a turn and none later in it: that is the result when thinking is fully removed from a Messages API request. Text and tool calls are the only content that Claude returns. Not every model permits this. Claude Haiku 5.5, with the ID `claude-haiku-5-5`, does so at `high` effort or lower, and the request asks for it by setting `thinking.type` to `"disabled"`.